A teacher of an evening programming class is asked by a student how an AI model can be given know-how for one particular job without pasting a long explanation into every request. He wants a precise definition to put on the board.

He takes it from the Claude Skills Cookbook, a guide in Anthropic's anthropics/claude-cookbooks repository on GitHub. The cookbook defines Skills as organized packages of instructions, executable code and resources that give Claude specialized capabilities for specific tasks. It suggests thinking of them as "expertise packages" that Claude can discover and load dynamically. The teacher underlines three parts of the definition: a Skill holds more than text, since it can include code and resources; it is aimed at a specific task; and Claude finds it and loads it dynamically.